A revenue operations specialist is writing a short internal guide for colleagues who will use Apollo through Claude. One colleague asks which named tools fill in missing details about people and companies, and whether there is one for handling many people at once. She wants the exact names so the guide is accurate.

The Apollo.io connector for Claude lists three enrichment tools in the Claude marketplace:

```
apollo_enrich_organization
apollo_enrich_person
apollo_bulk_enrich_people
```

Enrichment means adding data to a record. The listing says the connector enriches companies from their website domains with industry, headcount, revenue, and funding details, and enriches people with work emails and, where available, phone numbers. Revealing phone numbers uses additional credits, a point she adds to the guide. The names point to one organization, one person, and people in bulk, which answers her colleague's question.